**Reference sheet: what the Unblocked plugin works with**

*What it is.* Unblocked appears among the plugins on the Claude marketplace (claude.com/marketplace/plugins/unblocked) under the tagline "Bring full context to every agent and AI tools." The listing's one-line description of the product is "the context layer for agentic software development."

*Coding agents.* Five agents are named as working with Unblocked over MCP (Model Context Protocol):

- Claude Code
- Cursor
- Windsurf
- GitHub Copilot
- Codex

*Other ways in.* MCP is not the only route. Unblocked can also be used through the Unblocked CLI, its command-line interface, and through the Unblocked API.

*Connected systems.* The listing names eleven services that Unblocked connects to and closes the list with "and more," so these eleven are not the complete set:

- GitHub
- GitLab
- Slack
- Microsoft Teams
- Jira
- Linear
- Confluence
- Notion
- Google Drive
- Sentry
- Datadog

*Tools.* The plugin's marketplace page lists two tools by name:

```
context_research
context_get_urls
```

The agents and the connected systems sit on opposite sides of the product. Agents such as Claude Code and Codex receive context from Unblocked, while services such as Slack, Jira and Datadog are what Unblocked connects to. GitHub shows up on both sides in different forms: GitHub Copilot is one of the supported agents, and GitHub is one of the connected services.